Warehouse staff use a small-screen assistant for quick sums. Its builder pipes Wolfram Alpha's raw output straight to the display, and people scroll past image links and plots to find one number.

Routing that output through Claude as a tool result solves this, since Claude then writes the reply that the user reads. The Claude Cookbook recipe on the Wolfram Alpha LLM API (April 3, 2024; Anthropic Python SDK, model set to `claude-haiku-5-5`) demonstrates it with a tool named `wolfram_alpha`.

In the recipe's example output, Claude condensed the long result into a short natural-language answer. For the query "square root of 1764", Wolfram Alpha returned 42, a number line, both roots (42 and -42) and plots. Claude's final response, with stop reason `end_turn`, was one sentence: "So the square root of 1764 is 42." The builder should display that final response in place of the raw text.